**What `aws_review` means for Claude Opus 5.6**

`aws_review` is one example of an Amazon Bedrock data retention mode that keeps prompts and responses. Claude Opus 5.6 runs only in a mode of that kind unless Anthropic or AWS has confirmed that the account can use the model with zero data retention. The rule comes from the model's status as a Covered Model: Covered Models require 30-day data retention, except for customers who qualify to use them with zero data retention. Your account team can tell you whether you qualify.